"Manage issuers and workspace-scoped rules through the API" is the final step in bootstrapping a workload to administer Workload Identity Federation (WIF) on Claude Platform. By then, an `org:admin` federation rule has been created in the Claude Console and the workload can obtain an access token. From here the workload creates and maintains federation configuration through the Admin API. SDK and `ant` CLI workloads rely on their configured federated client. A curl workload relies on the minted `org:admin` token stored in `ANTHROPIC_AUTH_TOKEN`.